**Matching where an API expects its token to a Claude Tag credential type**

The place where an API looks for its secret decides the credential type for a Claude Tag custom connector. If the token belongs in the query string or request body rather than a header, choose **Body parameter**. If the API takes a user and password as `Authorization: Basic <base64(user:password)>`, which is HTTP Basic authentication, choose **Basic**. If it reads a key or token from `Authorization: Bearer <token>`, as most SaaS REST APIs do, choose **Bearer**.